A research-tools company has literature-review sessions that have grown large over weeks. After an upgrade, the team gave the server more memory. They're now returning to the earlier version, whose configuration still shows the smaller figure.

This matters in self-hosted Claude Managed Agents because a session that has outgrown the old release's limits ends permanently at its next turn. To guard against that, repeat whatever memory limit the server has now in the old release's files.

Where the limit goes depends on the deployment. On Kubernetes, set it in `server.resources.limits.memory`. On Docker Compose, set it on the server's service in the old `docker-compose.yml`.

The company runs Kubernetes, so its engineer copies today's limit into `server.resources.limits.memory` while preparing the old files, before the old release starts and the long review sessions take another turn.